On Monday morning, a fintech administrator finds that the new restriction on Claude Console organizations has locked a whole team out of Claude Desktop. His first instinct is to pull the entire managed profile off their machines.

That wouldn't help right away, because removing the whole profile lifts nothing until the app restarts. The quicker route in Claude Desktop 5.11492.0 or later is to edit the profile: set `enforceConsoleSignInOrgList`, the key that enforces the limit, to `false`, or remove that key. For Claude Console sign-in, the app applies the change shortly after its next configuration re-check, with no update and no restart.

He could instead add the team's organization ID to `forceLoginOrgUUID`, the list of allowed organizations. That change reaches Claude Console sign-in on the same timing, but it still starts the `relaunchEnforcementHours` countdown.